Nine models make up one advisor list that five executors share in the Claude API's advisor tool (beta), where the executor runs the task and consults the advisor for a plan. Three are Mythos models (`claude-mythos-5-2`, `claude-mythos-5-1`, `claude-mythos-5`), three are Fable models (`claude-fable-5-2`, `claude-fable-5-1`, `claude-fable-5`), and three are Opus models (`claude-opus-5-6`, `claude-opus-5-5`, `claude-opus-5`). The executors using this list are Claude Opus 5.5, Claude Opus 5, Claude Fable 5, Claude Mythos 5 and Claude Opus 5.6, the last suited to long-running agentic coding and knowledge work.